**Starting a fresh run in Claude Managed Agents**

Once an agent config and an environment template exist, a run still needs its own container with the right files in place. Claude Managed Agents calls that run a session. The Python request names the environment by ID, describes the agent with a type, ID and version, lists uploaded files under `resources`, and gives a title. All of it goes to `client.beta.sessions.create`, which ties the pieces together and launches a new container. In this example, `f` is a file object from the Files API.

```python
session = client.beta.sessions.create(
    environment_id=env.id,
    agent={"type": "agent", "id": agent.id, "version": agent.version},
    resources=[{"type": "file", "file_id": f.id, "mount_path": "calc.py"}],
    title="Fix calc.py",
)
print(session.id)
```